Anthropic's guide "How to prepare for AI-driven code modernization projects" reports a common internal debate over modernization type. In its authors' experience, the people closest to production want a transform, with the stack swapped and behavior held constant, to contain risk. On the other side are often engineers who want to pay down tech debt and business stakeholders with new requirements, who favor a reimagine, a rebuild with modified behavior. The authors call both positions reasonable. They warn that an unresolved question resurfaces later as an argument over whether a given change is "correct," and that building consensus adds initial friction but streamlines the project.